Every outage at Kenji's company spawns a new public Slack channel whose name starts with `inc-`. Each time, someone invites Claude, and someone else opens the admin settings to give it the incident-response access by hand while the outage is under way.

A Claude Tag channel rule removes those steps. It attaches a bundle, the unit of access Claude uses in a channel, to every channel whose name matches a pattern, instead of channel by channel. With a rule for `inc-*` and the incident-response bundle, Claude joins each new public incident channel and has the bundle's access there.

Kenji is a Claude Tag admin, which isn't enough for this job. Adding or removing a bundle on a pattern, or editing the patterns themselves, needs an Owner of the Claude organization. He asks an Owner to add the rule under **Claude's access** at `claude.ai/admin-settings/claude-tag`.